**We rely on the MCP connector. What should go on my risk list for Claude Sonnet 5.6?**

Put two items on it, both of which show up as 400 errors.

1. **Server names.** Claude Sonnet 5.6 rejects some MCP server names that Claude Sonnet 5.5 takes without complaint. Test yours, and rename any server that the API refuses.
2. **Changing tool lists.** When a Messages API request sends a thinking block back, the API verifies that the system prompt, tools, and messages ahead of that block are unchanged. If an MCP server's tool list changes, the request can fail that check, and Claude Sonnet 5.6 responds by default with the "bound to a different conversation" error.

The second risk can appear even when your own code edits nothing, because the change comes from the server.